**Light and dark themes in the Claude for Manufacturing artifact style**

The Claude for Manufacturing artifact style requires both a light and a dark theme on every page, and "Do not skip dark mode" appears in its list of things not to do. Skills follow one token structure exactly. A bare `:root` holds the light values. A `prefers-color-scheme` media query, guarded by `:not([data-theme="light"])`, supplies the dark ones. A `:root[data-theme="dark"]` rule repeats those values so that an explicit toggle wins in either direction.